**We linked a customer in our test app, but production gets 403 `user_profile_billing_not_authorized`. Another customer shows `disconnected`. What do these statuses mean?**

In Claude Platform linked billing (beta), check the connection status through the app you expect to bill from.

`not_connected` means the customer hasn't linked through this app. A link made only through another of your apps, such as a separate test app, doesn't carry over, which fits your first customer.

`disconnected` means the connection has ended. The status's `last_revoked_reason.type` says why, and the profile appears as **Unlinked** on your User profiles page.

In both cases the customer must link through this app, for the first time or again. Until they do, a request can bill only you, with `bill_to: "self"` in `billing_policy`.